`ANTHROPIC_LOG=debug` is an environment setting that enables the logging built into the Anthropic Python SDK, the library for calling the Claude API from Python. The value `info` works as well, written `ANTHROPIC_LOG=info`. In both cases the SDK emits its log records through `logging`, the module in Python's standard library.

```bash
export ANTHROPIC_LOG=debug
```